The `custom-connector` skill in Claude for Manufacturing allows two tiers of its seven-tier access ladder to serve the same system at once. When an API's rate limits are too low for the data volume, the skill tells Claude to move the bulk data path to Tier 7, the scheduled export, and to keep the API for events. In its words, "The two tiers coexist."